**Knowing where a rate ends up before giving it**

A plant setting up Claude for Manufacturing is meant to hear the destination of its labor, burden, margin and downtime figures ahead of any request for them. That destination is a private rates page in the plant's Claude account, with customer quotes and the setup page both excluded. Setting `MFG_*` environment variables is available as a stricter alternative. The duty to explain this first is placed on Claude by Step 10 of the plugin's `onboarding` skill.